The "one capability per case" check in Claude Platform's eval health checklist applies when diagnosis matters. A case that needs retrieval and reasoning and formatting together shows 0 whenever any one of the three breaks, so the score does not reveal which part failed. Such combined cases are fine for a headline number. They should be flagged when the user wants to know why variants (models, prompts or configurations) differ.